The tres-asset-balance-validation skill in the TRES Finance plugin for Claude Code filters position NFT tokens out of its regular comparison of TRES and DeBank balances. Examples it gives are `UNI-V3-POS`, `RCL`, `SAB-LOCKUP`, `SLP`, `STEER` and `UNI-V4-POS`. These rows are removed because the underlying token rows from the wallet's DeFi positions replace them.